The reporting database at Chen's company goes into maintenance without warning. His analytics agent must stop querying it immediately, even if Claude has just asked for another query.

`BetaToolRunner.removeTools()`, a method of the tool runner in the Anthropic TypeScript SDK, handles this on a runner created with `betas: ['inline-tools-2026-09-15']`. It takes the tools themselves or their names:

```ts
runner.removeTools(queryDatabaseTool);
// or by name
runner.removeTools('query_database');
```

The tool stops being run straight away. If the model has already called it in the message Chen is handling, the tool isn't run, and that call gets the same "not found" error result as a call to an unknown tool. Calls that have already started still finish, so a query in flight isn't cut off.

Server tools, which the API runs, are a separate case: removing one only tells the model.